**Q: Is there a hook to veto a browser call before it executes?** *Claude SDK browser toolset, Python. What happens if I never set one?*

Yes, pass a `confirm` callable when you construct the toolset. The browser toolset class is in beta in the Python and TypeScript SDKs, and in both the SDK calls `confirm` ahead of every call that is about to run, whichever member (browser action) it is. Returning `True` lets the call run, and returning `False` refuses it. TypeScript uses `true` and `false`.

With no callable, the SDK asks nothing. Leaving it out is an error only when you enable `javascript_exec` or `file_upload`: the constructor then raises a configuration error.

```python
from anthropic.tools.browser import BetaConfirmContext

def confirm(context: BetaConfirmContext) -> bool:
    return context.member != "file_upload"  # refuse uploads, run the rest
```